**Wrike plugin for Claude: blueprint and request form tools**

The Wrike plugin for Claude lists two tools for Wrike blueprints and four for Wrike request forms.

Blueprint tools:

```
search_blueprints
create_item_from_blueprint
```

Request form tools:

```
search_requestforms
get_requestform
prefill_requestform
submit_requestform
```

By their names, the blueprint tools search blueprints and create an item from one, while the request form tools search for forms, get a form, prefill it and submit it. The six are among the plugin's 24 tools in the Claude marketplace.